**My ant CLI calls ignore the customer token I exported. Why?**

*I set `ANTHROPIC_AUTH_TOKEN` to a linked customer's OAuth access token, but `ant` seems to authenticate as us. We use Linked billing.*

Check whether `ANTHROPIC_API_KEY` is also set in that environment. In Claude Platform Linked billing (part of the Claude Platform OAuth beta), each linked customer has an access token that can bill only that customer. Two kinds of client drop that token and send the API key when both are available: the `ant` CLI, and any Anthropic SDK client that picks the token up from `ANTHROPIC_AUTH_TOKEN`. Exporting the token therefore doesn't override the key. Unset `ANTHROPIC_API_KEY` wherever you use a customer's access token, and keep `ANTHROPIC_AUTH_TOKEN` set to the token for the `ant` command.